`oidc.scope_on_refresh` was added to the Claude apps gateway in Claude Code 2.1.260. It is meant for identity providers (IdPs) that return an id_token on refresh only when asked for `openid` again. The release also improved the gateway on Amazon Bedrock: input tokens for an aborted request are counted with AWS's free CountTokens API instead of a one-token request. This calls for granting `bedrock:CountTokens`.